**What do I need installed before trying the Claude Agent SDK quickstart?**

*Minimum versions? And do I need both Node and Python?*

You need only one of the two runtimes, depending on the language you choose. For the TypeScript version of the Claude Agent SDK, have Node.js 18.14 or later. For the Python version, have Python 3.10 or later. An older runtime, such as Python 3.9, falls below the quickstart's requirement.

The other prerequisite is an Anthropic account, which you can sign up for if you don't have one yet. During setup you also get an API key from the Claude Console and set it as the `ANTHROPIC_API_KEY` environment variable in the shell where the agent will run.